To keep a multi-turn Claude conversation within an input budget, measure it after every reply as `response.usage.input_tokens + response.usage.output_tokens`; the reply counts since it is sent next time. Once that exceeds a limit chosen close to the budget, and more turns remain, ask for a summary using the conversation's own model and system prompt. Overwrite the history only when the stop reason is `"compaction"`, never append to it, and otherwise retry after the following turn. This pattern is the on-demand compaction loop, a beta feature, shown in Python:

```python
summary = client.beta.messages.create(
    model="claude-opus-5-6",
    max_tokens=16000,
    system=SYSTEM,
    betas=["compact-2026-09-04"],
    messages=history,
    compaction={"type": "summarize"},
)
if summary.stop_reason == "compaction":
    history = [{"role": "assistant", "content": summary.content}]
```